`oauth.callbackHost` is an enum in a Claude Desktop on 3P `managedMcpServers` entry that signs in with the organization's own OAuth client, the option called Bring your own client. It sets the host of the sign-in callback and takes one of two values, `127.0.0.1` or `localhost`. Choose `localhost` only if the redirect URI registered with the identity provider specifies it.

```json
"oauth": {
  "clientId": "<client-id>",
  "callbackHost": "localhost"
}
```